**Design note: storing project collaborators fetched from the Claude Compliance API**

*Goal.* An internal dashboard shows who can reach each Claude project. Its data comes from the List project collaborators endpoint of the Claude Compliance API, `GET /v1/compliance/apps/projects/{project_id}/collaborators`.

*Project key.* The `project_id` path parameter expects the project ID as the list endpoint returns it, for example `claude_proj_abc123`. The dashboard stores that string unchanged and reuses it when it builds request URLs.

*Principal columns.* A principal is the party that was granted a role. A single "user" column would be too narrow, because several kinds of entry refer to many people and each kind has its own identifying field. The table stores the entry's `type` next to a principal value taken from the matching field:

- For `"group"`, the value is `group_id`, the tagged ID of an RBAC (role-based access control) group that was granted a role on the project.
- For `"organization"`, the value is `organization_uuid`, the UUID of an organization that was granted access as a whole.
- For `"organization_role"`, the value is `organization_role`, the org-level role whose holders all receive the grant.
- For `"user"`, the value is `user_id`, which may be null for a deleted account.

The dashboard labels the two organization types differently, since one covers the entire organization and the other covers the members with a particular org-level role.

*Ordering.* The endpoint returns entries in chronological order of `granted_at`, and when timestamps match, the underlying role-assignment UUID decides. The dashboard keeps rows in the order received, which gives it a timeline of grants without further sorting.